**We upgraded a classic claude.ai project a while back, so it's now in the new projects experience. The older sessions show up under the new project when I list them, so deleting the project should take them out too, right?**

Being listed there is no promise of deletion. Up to the moment of the delete, the Compliance API lists sessions from before the upgrade under the new project. Once you call Delete project, those pre-upgrade sessions can still remain. This applies to Claude Enterprise projects in the new projects experience that were upgraded from a classic project. Don't treat the session list that you pulled beforehand as a record of what the delete erased, because the older entries in it may have survived.